A log line announcing a phase by name cannot be built from the phase's start event alone. In a Claude Managed Agents (beta) dynamic workflow run, `workflow_run.phase_started` identifies the run with `workflow_run_id` and the phase with `workflow_run_phase_id`, and it carries no name. The human-readable text was sent earlier, when the run was announced. On `workflow_run.created`, the `phases` field gives the `id`, `name` and `description` of every phase the workflow declared, so the logger needs to keep that list for each run.